How many models can serve customers while their safety data sits in a bucket that the company or the customer holds? The answer is three, 16 or "All models", depending on the platform. Three, namely Claude Fable 5, 5.1 and 5.2, applies to Claude Models on Google Cloud (Google managed) and Amazon Bedrock (bedrock-runtime). Sixteen applies to Claude Models on Google Cloud (Anthropic managed) and the Claude API. "All models" applies to Claude Platform on AWS. These counts describe Enterprise Frontier Safeguards (EFS) for customer traffic, a beta feature on the Messages API.